`stop_reason` set to `"tool_use"` is the Claude Messages API's marker for a client tool call, meaning a call to a tool that runs in the developer's application. The response that carries it includes one or more `tool_use` blocks, so code should not assume there is only one. The developer's code runs the operation and replies with a `tool_result`. In the Anthropic Python SDK, every block of that type can be gathered from the content:

```python
tool_uses = [block for block in response.content if block.type == "tool_use"]
```